# Worked example: finishing an optimization run on an Agent Skill

Dana maintains an Agent Skill for spreadsheet-style data. She has revised its description over five iterations, using a train set of labeled prompts to guide changes and a held-out validation set to see whether those changes carried over. An earlier iteration had the highest validation pass rate, so she selects that one instead of her final draft.

Her first move in applying it is to open `SKILL.md` and update the `description` field in the frontmatter. The original fit on one line, `description: Process CSV files.`, but the winning text does not. She writes it as a YAML block, placing `>` after the key and indenting each line that follows:

```yaml
description: >
  Analyze CSV and tabular data files — compute summary statistics,
  add derived columns, generate charts, and clean messy data. Use this
  skill when the user has a CSV, TSV, or Excel file and wants to
  explore, transform, or visualize the data, even if they don't
  explicitly mention "CSV" or "analysis."
```

A colleague suggests rerunning the existing prompts as the final test. Dana points out that those prompts were already involved: the train set shaped her revisions, and the validation set decided which iteration won. She writes a handful of new prompts instead, some that should load the skill and some that should not, giving them file paths, column names and casual wording so that they resemble real requests. She runs them through the same eval script that measured trigger rates earlier. Because the optimization process never saw these prompts, their results are an honest check on whether the description generalizes.